Charging a Claude API request to a customer's Claude organization through the Linked billing beta takes three pieces. First, identify the user profile holding their connection. Second, send the beta header `user-profiles-billing-2026-10-01`. Third, add `billing_policy` to the body with `bill_to` set to `"user_profile"`. The Python SDK accepts all three on `client.beta.messages.create`:

```python
message = client.beta.messages.create(
    model="claude-opus-5-6",
    max_tokens=1024,
    messages=[{"role": "user", "content": "Summarize this order."}],
    user_profile_id="uprof_01HV9Z",
    betas=["user-profiles-billing-2026-10-01"],
    billing_policy={"type": "billing_policy", "bill_to": "user_profile"},
)
```